A 400 error from the Claude API on a request that uses async tools can come from an unsupported property on the wait tool's definition. Five optional properties that other tools may carry are rejected there: `defer_loading`, `strict`, `input_examples`, `allowed_callers`, and `eager_input_streaming`. A helper that adds one of these to every entry in the `tools` array therefore has to skip `wait_20261101`. The one optional tool definition property it does take is `cache_control`, for marking a prompt-cache breakpoint.